**Audience of the Claude Agent SDK recipes**

The Claude Agent SDK recipes in Anthropic's claude-cookbooks repository assume that the reader has some level of familiarity with Claude Code. Their README describes the ideal reader as someone who has already been using Claude Code for coding tasks and who would like to apply its "raw agentic power" to tasks beyond software engineering. For that reader, the recipes are meant as a way to get started.